**How do I see all my matters at once in the AI Governance plugin, and how can I tell which one I'm in?**

Run `/ai-governance-legal:matter-workspace list`. The matter-workspace skill, part of the ai-governance-legal plugin in Anthropic's claude-for-legal repository, tells Claude to go through every `matters/*/matter.md` file, pull each matter's status from its front-matter or first few lines, and print a table with these columns:

| Slug | Client | Matter type | Status | Opened | Active |
|---|---|---|---|---|---|

A `*` marks the matter that is currently active. If closed matters exist in `_archived/*`, they are shown too, under a separate "Archived" heading.